A tutoring app's developer wrote a shortcut for her event viewer: if the address is all zeros, tag the row "done by Anthropic". She noticed the pattern on memory-related events and assumed it meant a server-side action.

The Compliance API Activity Feed gives that value a narrower meaning. On `platform_memory_store_created`, `platform_memory_created`, `platform_memory_updated`, and `platform_memory_deleted`, an `ip_address` of `0.0.0.0` indicates that no client address was recorded. It reveals nothing about whether the user or Anthropic performed the action, so the tag has to go.

```python
ip = activity["actor"].get("ip_address")
shown = "no address recorded" if ip == "0.0.0.0" else ip
```

This Python version displays what the value means on those four memory activity types and leaves the question of who acted open.